"This is safe, the caller already holds the lock," Ingrid wrote under Claude's comment about a race condition in her firmware tooling. The conversation stayed open afterward, and she wondered whether Claude would ever see what she had written.

In Code Review, Claude's managed service for GitHub pull requests, replying to a comment is how an author explains or disagrees with a finding, and the thread remains open after the reply. The response comes with the next review of that pull request. That review reads the replies on its earlier findings and can either resolve the thread or post one follow-up reply. If Ingrid wants to bring that next review about, she can comment `@claude review` as a top-level pull request comment.